Two tabs might open during a single browser call, with one closing again before the call ends. In the browser use tool (`browser_toolset_20260801`) on the Claude API, only the survivor gets an entry, such as `{"type": "tab_opened", "tab_id": "tab-5"}`, and `tab-5` must also be listed in the `tabs` inventory of the same report. Had both stayed open, each would get its own entry. These entries, together with download events, go in the `state_changes` field of the `browser_state` block.